**Subagent message box and Fast mode switch (Claude Code 2.1.345)**

The subagent message box was added to Claude Code on the web with the 2.1.345 release of December 10, 2026. It appears in a running subagent's panel in most new cloud and Remote Control sessions, and Remote Control needs Claude Code v2.1.339 or later for it. The Fast mode switch was added for Remote Control in the same release. It sits in the model menu at claude.ai/code, shows in sessions where fast mode is available, and requires Claude Code v2.1.340 or later.